An empty list and a list of several final results are both possible outcomes when Anthropic's Python example for async tools on the Claude Messages API collects background work. The wait ends at the first completion or at the timeout, whichever comes sooner:

```python
futures.wait(running.values(), timeout=seconds, return_when=futures.FIRST_COMPLETED)
```

Afterward the code checks each entry of `list(running.items())`, where `running` maps a `tool_use_id` to its future, and skips those for which `future.done()` is false. The helper that behaves this way is `take_finished(seconds)`.